**Maven and Gradle in a sandbox with the gateway on**

Maven and Gradle, like other Java tools of their kind, reach nothing from a self-hosted Claude Managed Agents sandbox once the egress gateway is on. In that mode, the gateway is the sandbox's only route to the internet, and programs find it through `HTTPS_PROXY` and related variables. These Java tools don't read those variables, which leaves them without a path out.